While upgrading an async travel-itinerary service from 0.x to 1.x of the `anthropic` Python SDK, a developer learned that reading a response body now needs `await`. He put `await` in front of everything on the response object, and his monitoring code, which records status, timing and retry counts, stopped working.

The object comes from `.with_raw_response`, the accessor that exposes the HTTP response. Its metadata did not change in the upgrade. `.headers`, `.status_code`, `.url`, `.request_id`, `.retries_taken`, `.http_response` and `.elapsed` are plain attributes in both versions, and they are never awaited, even on the `AsyncAPIResponse` that async clients return in 1.x. He removes the extra keyword from those lines and keeps it for methods that read the body:

```python
raw = await client.messages.with_raw_response.create(...)
print(raw.status_code, raw.request_id, raw.retries_taken, raw.elapsed)
message = await raw.parse()
```